**Deployment budgets in Claude Managed Agents**

A deployment budget in Claude Managed Agents is the session budget set on a deployment, an option added on August 7, 2026. The deployment applies it to each session that it starts. As with a budget on a single session, it is a hard spending cap priced at public list rates, and the amount is given in cents, with "500" meaning $5. A session that reaches the cap pauses with the `budget_reached` stop reason.